Kenji, a data engineer, built a pipeline where a quick model reads each report and a second model writes the final answer. The final answer says little about regional sales for one quarter, and he has never looked at the text passed between the two steps.

The Claude Cookbook recipe "Using Haiku as a sub-agent" (published March 13, 2024) uses this design, with Claude Haiku 5.5 sub-agents extracting from PDFs and Claude Opus 5.5 writing the response. Its sample output shows that an extraction can be incomplete. The Q2 FY2023 extraction for Apple stopped mid-sentence in its Geographic Segment Performance list, right before the closing tag of the XML wrapper:

```
- **Americas:** Declined 7.6% in Q2 ($37.8B vs. $40.</info>
```

The `</info>` tag was present even though the text was cut off. Kenji should display each extraction, as the recipe does, and read how it ends.